A product manager with no programming background waits months for features to leave the engineering backlog. She asks a colleague what would actually change, for her and for customers, if the company gave staff an AI that writes code.

Her colleague points to Anthropic's case study on Rakuten's use of Claude Code. It claims three effects of "AI-nization," Rakuten's strategy of weaving AI throughout its business operations. Complex technical challenges become manageable. Non-engineers can contribute to development. Customer features ship in days instead of months. On the second point, Yusuke Kaji, Rakuten's General Manager of AI for Business, said that colleagues from non-technical roles can contribute to coding projects without directly editing code, thanks to the terminal interface. On the third, the study reports that average time to market for new features fell from 24 working days to 5 days. These claims describe Rakuten's experience as Anthropic reports it.